Finding the precise words someone used in a meeting, together with the point in the meeting when they spoke them, is something Claude can do for a user's Fireflies meetings. The search can start from a keyword, a person, a date or a channel. Claude gains this ability through Fireflies, a connector listed in the Claude marketplace.